New hires at a hotel chain get sorted into teams by a small provisioning service, which creates groups and assigns tailored roles in the company's claude.ai organization. Its HTTP helper adds a special header on group and role calls only, and the owner would like one code path for everything.

On August 19, 2026, the Admin API user-management endpoints for Claude Enterprise (claude.ai) organizations came out of beta. They cover members, invites, groups, and custom roles. Group and custom-role requests no longer required this header:

```
anthropic-beta: ce-user-management-2026-07-13
```

Requests that still sent it were accepted unchanged, so the special case can be deleted whenever convenient, and older deployments keep working. The service should keep its direct HTTP calls: when the Admin API reached the SDKs and `ant` CLI on August 26, 2026, the Claude Enterprise user-management endpoints remained curl-only.